**Q: I've taught for twenty years and seen plenty of software that just added work. What do districts actually get from Panorama's Claude integration?**

Anthropic's case study on Panorama, a K-12 education company, lists three things that the integration enables districts to do: identify patterns across previously disconnected information, detect at-risk students earlier, and develop tailored support strategies. It also speaks to workload. By its account, Claude streamlines educators' work rather than burdening them with another technology, because it automatically generates insights that would otherwise require hours of manual analysis. The case study does not name the Claude model version involved.